**Worked Example: Tidying Up Months of Chats in Claude's New Look**

Priya has a Pro plan and uses Claude for Windows with the new look, the beta layout rolling out gradually on Free, Pro, Max, and Ultra plans (not Team or Enterprise). She wants to review old chats and clear some out.

Her sidebar's Recents list shows only the last day's chats; Recents displays either those or the most recent ones. Hovering over it and clicking the filter icon would show the last week or "All chats," but she clicks "Show all," which opens the rest in Library. Library arranges chats and artifacts by day.

One chat about a kitchen remodel belongs to a project, so she finds it by opening that project from Projects in the sidebar. For a recipe chat she half remembers, she presses Ctrl+K, the Search shortcut on Windows and Linux that corresponds to Cmd+K. Search also sits at the bottom of the sidebar.

Next she reviews what she has shared by going to Library > Anyone > Shared by you. She opens one chat there and unshares it with Share in the upper right corner; the "···" next to the chat's title would also work. Her archived chats are at Library > filter icon > Status > Archived, and her artifacts at Library > Type > Artifacts > All types.

To remove a batch of chats together, she goes to Library > Type > Chats, clicks the filter icon, chooses Select, and deletes the ones she no longer needs.